**Layout and naming under `/mnt/memory/`**

`/mnt/memory/` holds one directory per memory store (beta) attached to a Claude Managed Agents session. Each directory name is a filesystem-safe slug of the store's display name: letters are lowercased, and every run of non-alphanumeric characters becomes a single hyphen. A store called "Demo Memory" mounts at `/mnt/memory/demo-memory/`. The sandbox mounts the parent directory read-only, so a write to a path under `/mnt/memory/` that lies outside a store's mount path fails. Amazon Bedrock does not mount stores this way; its agents use memory tools that the service runs.